**Giving a new session access to persistent memory**

To let a Claude Managed Agents session use text saved by earlier sessions, the developer has to act at session creation, since that is the only point at which a memory store can be attached. Leaving `access` unset grants `read_write`; choosing `read_only` is the other option. Up to 4096 characters fit in `instructions`. These fields, along with the store's `memory_store_id`, form one entry in the session's `resources[]` whose type is `memory_store`:

```
{type:"memory_store", memory_store_id, access, instructions}
```